**If we connect our knowledge base to the human-resources plugin, do people still need to paste the handbook in every time? My understanding is that Claude goes and finds the document itself.**

Your understanding is right. The policy-lookup skill in Anthropic's human-resources plugin refers to this connector by the placeholder `~~knowledge base`. When it is connected, the skill tells Claude to search the employee handbook and policy documents automatically. It also tells Claude to cite the specific document, section and page number for what it finds. Pasting the handbook belongs to the standalone way of using the skill, which is available when no knowledge base is connected.